**Q: Claude Code just says "Could not compact." What now?**

Read the rest of the message first. When Claude Code shows `Could not compact`, the message may name a command, and if it does, running that command is the fix.

If no command is named, look for an error shown in the message. Fix that error, then run the compaction command yourself:

```
/compact
```

The order matters in that second case: resolve the displayed error first and run `/compact` afterward. This recovery applies in the Claude Code CLI, the Desktop app and cloud sessions, because all three wrap the same CLI.